**Why an imported personal detail can be missing from Claude's memory**

A person pastes memories from another AI service into Claude's import flow and later finds that a personal detail with no link to work is absent. This can follow from the design of the legacy Claude memory experience, which centers on work-related topics so that Claude is more effective as a collaborator. Retention of non-work personal details is therefore not guaranteed. Legacy users are those who see Memory under Settings > Capabilities or the Generate memory from chat history setting. Importing is still experimental, and legacy Enterprise plans currently can't use it.